An event planner's developer has buttons rendering nicely in the chat, yet clicking them changes nothing in the conversation. He needs the click to turn into something said. In the `build-mcp-app` skill of the `mcp-server-dev` plugin (anthropics/claude-plugins-official), the picker and confirm widget templates report the user's action with `app.sendMessage`, where `app` is the widget's `App` instance from `@modelcontextprotocol/ext-apps`. The call takes `role: "user"` and a `content` array holding a text item. The confirm template wires its button like this:

```js
document.getElementById("confirm").addEventListener("click", () => {
  app.sendMessage({ role: "user", content: [{ type: "text", text: "Confirmed." }] });
});
```

The picker uses the same call with the text `Selected: ${it.id}`. Display-only widgets such as charts differ: they do not call `sendMessage` and simply render.